**Is it safe to keep passing an old user profiles beta value?**

*We hardcoded `user-profiles-2026-09-04` months ago. I figure the Python SDK still maps that response onto its types, so we can leave it alone, right?*

No, the types do not cover it. As of version 2.18.0 (2026-12-07) of the Anthropic Python SDK, passing `user-profiles-2026-08-18` or `user-profiles-2026-09-04` to the beta user profiles resource returned that older format, which the SDK's types do not describe. From that release, the resource sent no beta value by default and had the same fields as the generally available resource, plus `policy_attestations`. To get responses that match the types, stop passing the old value. The value needed for reading or writing `policy_attestations` was a different one, `platform-efs-attestation-2026-11-05`.